"Nobody told us our storage had a problem," a shipyard writes to the vendor of its maintenance-manual assistant. The vendor's team had seen a notice from Anthropic and assumed the shipyard got a copy.

It probably didn't. The vendor offers Enterprise Frontier Safeguards (EFS), and the shipyard holds its own bucket. When a bucket fails its daily check, or when a key is revoked or disabled, Anthropic's email is usually addressed to the organization offering EFS, not to that organization's customer. Passing the news on is the vendor's job: it tells whichever customer holds the affected key or bucket, and that customer fixes the failure in their own cloud account. The vendor also shouldn't treat the email as its only signal, and should ask customers with their own bucket to check that new objects keep arriving.